**LLM auditing my Claude eval cases one by one: which defects should it look for?**

A per-case auditor is a model call that reads one case's prompt, reference answer and grader description. Have it answer yes or no on seven flags:

- `ambiguous`: two careful experts could reasonably disagree on the correct answer.
- `gold_suspect`: the reference answer looks wrong, incomplete or arguable.
- `answerable_from_memory`: a well-read model could answer without doing the intended work.
- `grader_too_strict`: the grader would reject clearly correct answers.
- `grader_too_lenient`: the grader would accept clearly wrong answers.
- `trivially_cheatable`: a shortcut satisfies the grader without solving the task.
- `other`: anything else would make the case's result misleading.

The grader gets two flags, one for each direction in which it can err.